Claude for Nonprofits is a plugin of skills and connectors for Claude whose fundraising support runs from finding funders through proposals and reports. Fundraising is not its only area. According to the Claude changelog, the plugin also takes on work in three further areas of a nonprofit's operations: marketing, hiring, and board support.